**Newer Opus, bigger window, right?**

*I assumed Claude Opus 5.6 gets more context and longer replies than Claude Opus 5.5, since that's what a version bump usually means to me.*

Not in this case. Both models have a 1M-token context window and a 128K-token maximum output. Both are priced at $4 per million input tokens and $20 per million output tokens. Each runs adaptive thinking (the model decides how much to think) that is always on, and each defaults to `medium` effort on the Claude API.

In the lineup comparison, one column differs: the reliable knowledge cutoff. It is June 2026 for Claude Opus 5.5 and October 2026 for Claude Opus 5.6. For anything beyond those headline specs, check the migration guide from Claude Opus 5.5 to Claude Opus 5.6.